`transparency_log_leaf_index` is the field that gives an Access Transparency event's position in the organization's transparency log (beta, Compliance API). Events that the Activity Feed serves without an index on a verifier's first run are the organization's pre-log history. After that, the rule is strict for as long as the organization is enrolled in Access Transparency: no event may newly appear without an index.